The marketing manager at a family-owned grocery chain is eager to try AI, but her honest tally across the company's systems and leadership came to only 12 points. She wonders whether she should start anyway.

That tally used the readiness matrix in Anthropic's Enterprise AI Transformation Guide for Retail, which scores eight dimensions from 1 to 6. Its scoring guide labels 8-15 points Building Readiness, the lowest of three bands.

The recommendation for this band has an order. A retailer should secure executive sponsorship and unify customer data first, and only then launch a single controlled pilot. In her case, that means winning a senior sponsor and bringing customer data together before running one contained test. The guide suggests 2-3 strategic pilots only for the next band, Moderate Readiness, which starts at 16 points.